What happens to files already stored when the expiry period gets shorter? In customer-owned Amazon S3 storage for Enterprise Frontier Safeguards (beta), they fall under the new period too. Dropping below the 2,555-day default, for instance, can expire older Safety Case files and team responses, and it can remove earlier versions as well. The setting with this retroactive effect is `ReviewExpiryDays`, known in Terraform as `review_expiry_days`.